**The Cost page versus the CCU line item on Claude Platform on AWS**

On Claude Platform on AWS, the Claude Console's **Cost** page breaks costs down by model and by workspace. AWS Cost Explorer presents spending differently, as the aggregated Claude Consumption Unit (CCU) line item. Invoicing is managed by AWS Marketplace. For control over spending, the **Spend limits** page shows current limits, and a user with the Admin role can set monthly limits there for the organization and for its workspaces.